**Deleting a doc in Claude Docs**

Delete in Claude Docs is a permanent action that only the doc's owner, the person who created it, can take. Claude Docs has no trash, so a deleted doc isn't held anywhere for restoring. The deletion affects more than the owner: after it, the doc becomes unavailable to everyone it was shared with, whether they were Viewers, Commenters, or Editors.